For a museum's virtual tours, a media technician is designing an on-screen pad with four arrows and two magnifier buttons, so that a remote guide can steer the camera in the exhibit hall. She needs one call per button and a sensible number to pass to each.

The Zoom Meeting SDK's `IMeetingCameraHelper`, which controls a remote participant's camera once permission is granted, has six movement methods. `TurnLeft` and `TurnRight` pan, `TurnUp` and `TurnDown` tilt, and `ZoomIn` and `ZoomOut` zoom. The Zoom plugin's Windows Meeting SDK guide says that all of them accept a range value from 10 to 100, with a default of 50, and that a higher value means faster or larger movement.

```cpp
cameraHelper->TurnLeft(50);   // Pan left
cameraHelper->TurnRight(50);  // Pan right
cameraHelper->TurnUp(50);     // Tilt up
cameraHelper->TurnDown(50);   // Tilt down
cameraHelper->ZoomIn(50);     // Zoom in
cameraHelper->ZoomOut(50);    // Zoom out
```

For gentler adjustments she can pass values nearer 10.